`Read`, a tool exposed by Claude Code's MCP server (`claude mcp serve`), lets a client view what a background command has written so far. Take the path from the `backgroundOutputPath` field of the Bash or PowerShell result (Claude Code v2.1.295 or later) and pass it as `file_path`. The client can also open that file directly. Called with `file_path` alone, `Read` gives back only the first page, and it fails if the file is over the size limit.